**Why can't we just claim our domain first in Claude Enterprise? It seems like the obvious starting point.**

It has to wait for the other groundwork. Claude Enterprise has four must-do prerequisites before group setup: at least two directly assigned Owners, a configured identity provider connection with single sign-on enforced, a provisioning app in your identity provider, and a verified domain with claiming on. Domain claiming is the last of the four. Claiming routes everyone who signs in with an address on your domain into your organization, so each of those people needs a working way to sign in once their account moves. The earlier steps are what give them that way in, which is why claiming follows them.